**Changing or clearing a plugin's installation setting for a target, in Go**

An organization plugin's installation setting is addressed by target at /v1/organizations/plugins/{plugin_id}/installation_settings/{target}. A POST there changes the setting and yields `*anthropic.BetaPluginInstallationSetting`, and a DELETE takes it away and yields `*anthropic.BetaDeletedPluginInstallationSetting`. The positional string in each Go call is the target, so a plugin ID must not be placed in it. Anthropic's Go SDK calls the POST `Update` and the DELETE `Remove` (not `Delete`), both beta methods on `client.Beta.Organization.Plugins.InstallationSettings`.

```go
client.Beta.Organization.Plugins.InstallationSettings.Update(ctx context.Context, target string, params anthropic.BetaOrganizationPluginInstallationSettingUpdateParams) (*anthropic.BetaPluginInstallationSetting, error)
client.Beta.Organization.Plugins.InstallationSettings.Remove(ctx context.Context, target string, params anthropic.BetaOrganizationPluginInstallationSettingRemoveParams) (*anthropic.BetaDeletedPluginInstallationSetting, error)
```